**Adaptive thinking: when the thinking happens**

Adaptive thinking (`thinking.type` of `"adaptive"` on the Claude API) lets a model such as Claude Sonnet 4.6 think when the request calls for it. Extended thinking (`"enabled"`) works on a fixed pattern, with thinking at the start of each assistant turn. Under the adaptive mode some responses therefore contain no thinking block, and code that assumes one must be updated. Select blocks by their type, as in this Anthropic Python SDK loop:

```python
for block in response.content:
    if block.type == "text":
        print(block.text)
```